An operations analyst at a consulting firm is preparing a short report for her manager. The question is simple: on last Tuesday, which of the company's chat projects saw activity? She wants the answer broken out project by project.

Anthropic's organization analytics API has an endpoint for this, called Get Chat Project Usage. It returns per-project activity for a given day, so it matches both parts of her question: the breakdown by project and the single date. The request is a GET:

```
GET /v1/organizations/analytics/apps/chat/projects
```

The results use cursor-based pagination, meaning they arrive in pages and a cursor marks where the next page begins. If the activity for that day spans more than one page, her script has to keep following the cursor to collect every project in the report.